Cropping a PDF page in Python takes four numbers in points, one each for the left, bottom, right and top edges. After those are assigned, the page is handed to a writer with `add_page` and saved as a separate file. Anthropic's pdf skill, in skills/pdf/REFERENCE.md of anthropics/skills, does this with pypdf's `PdfReader` and `PdfWriter`, and the attribute that holds the four edges is the page's `mediabox`.

```python
from pypdf import PdfWriter, PdfReader

page = PdfReader("input.pdf").pages[0]
# left, bottom, right, top in points
page.mediabox.left = 50
page.mediabox.bottom = 50
page.mediabox.right = 550
page.mediabox.top = 750

writer = PdfWriter()
writer.add_page(page)
with open("cropped.pdf", "wb") as output:
    writer.write(output)
```